**Picking a model that the server accepts in fast mode out of the box**

For a fast-mode agent with no extra server configuration, start from a self-hosted Claude Managed Agents server on the `anthropic` provider or on a model gateway whose format is `anthropic-messages`. Two models won't deliver. Claude Opus 4.6 takes `speed: "fast"` yet keeps to standard speed, and Claude Opus 4.8 has the setting refused, matching the Claude API. The models accepted by default are Claude Opus 5, Claude Opus 5.5, and Claude Fable 5.2.